Replacing an API key with some other form of authentication leaves a restricted call just as restricted. Where a key would fail, a Claude API access token fails too, and any other Claude credential from outside the session's organization fails across all the restricted calls. Tool results from a self-hosted worker inside the sandbox travel as session events and fall under that rule (400, or 400 or 403 for another organization, staged from December 14, 2026). All three outcomes belong to the Claude API restrictions on `limited` cloud sandboxes in the Claude Managed Agents beta.